An administrator at a consultancy wants to find the workspaces tied to a handful of particular user profiles. His Java script lists every workspace in the organization and discards most of them.

Version 3.18.0 of the Anthropic Java SDK (`anthropic-sdk-java`), released on 2026-12-07, added a `user_profile_ids` filter for listing workspaces. With that version or later, he passes the profile IDs to the list call and drops his own filtering step.

Two smaller additions in 3.18.0 are relevant to administrative scripts like his. Workspaces gained the `storage_capacity_reached` error code, which his error handling can now recognize by name. Organization skills analytics gained `plugin_id`, which he can include when he reports on skill usage.